**Remote connectors for cloud services**

A remote connector, which links Claude to a tool through the web, is the right choice for a cloud or SaaS service that the user signs into. Slack, Notion, Linear and GitHub are examples, and so is a company's own SaaS product. After such a service is connected, it is available on all Claude surfaces: web, mobile, Cowork, Claude Desktop and Claude Code.